**Moving federation settings from code into the Pod spec**

A team on EKS may prefer to keep Workload Identity Federation IDs in Kubernetes configuration rather than in source code. The Anthropic SDK supports this: once the container's environment holds the values below, the Claude API client can be built without arguments (in Python, `anthropic.Anthropic()`) and picks them up automatically.

```yaml
env:
  - name: ANTHROPIC_IDENTITY_TOKEN_FILE
    value: /var/run/secrets/anthropic.com/token
  - name: ANTHROPIC_FEDERATION_RULE_ID
    value: fdrl_...
  - name: ANTHROPIC_ORGANIZATION_ID
    value: 00000000-0000-0000-0000-000000000000
  - name: ANTHROPIC_SERVICE_ACCOUNT_ID
    value: svac_...
  - name: ANTHROPIC_WORKSPACE_ID
    value: wrkspc_...
```